A meal-planning chatbot asks Claude to condense a long conversation, and now and then nothing usable comes back. The developer reused the small `max_tokens` value from ordinary chat turns, assuming that it limited only the visible text.

The request in question is on-demand compaction, a beta feature of the Claude API (header `compact-2026-09-04`). An application sends its conversation with `compaction: {"type": "summarize"}` and receives a `compaction` block holding a summary. On such a request, `max_tokens` is a ceiling for the entire call. Thinking that happens before the summary counts against it too, and a call that hits the ceiling yields no summary at all.

The fix is a larger limit on the compaction call. With the Python SDK, where `history` is the conversation's message list:

```python
import anthropic

client = anthropic.Anthropic()

summary = client.beta.messages.create(
    model="claude-opus-5-6",
    max_tokens=16000,
    betas=["compact-2026-09-04"],
    messages=history,
    compaction={"type": "summarize"},
)
```